**Threshold compaction data handling: which endpoint is in scope?**

`/v1/messages`, when the request includes `context_management`. Threshold compaction is the beta Claude feature that summarizes older context automatically once input tokens hit a trigger, and on the Messages API you opt in by placing a `compact_20260112` edit in `context_management.edits`. That combination of endpoint and parameter is what the feature's data handling terms name. The terms themselves have two parts. The feature is eligible for zero data retention, with restrictions that apply to Covered Models, and it is not eligible for HIPAA.